Upload is the Files API operation that brings a file onto Claude Platform so that it can be used as a resource of a Claude Managed Agents session. Its HTTP form is a `POST` to `/v1/files`. In the TypeScript SDK it belongs to the beta namespace and takes an object with a `file` property:

```ts
const uploaded = await client.beta.files.upload({ file });
```

Files uploaded this way appear in an unfiltered List of the account's files.